**Do IP allowlist calls eat into the same rate limit as the rest of my Claude Admin API automation?**

They have their own. The Admin API's IP allowlist endpoints (beta, `admin-ip-allowlist-2026-10-22`) are limited separately from other Admin API endpoints, at 300 reads per minute and 60 writes per minute. Both numbers are per organization, so all of your jobs draw on the same allowance.

A write that leaves the list unchanged still uses up one of the 60. If you post on a schedule, read first and skip the write when nothing needs to change.

Going over either limit returns a 429. Pause for the time given in the response's `retry-after` header before sending again.